**`McpOauthValidate` and `mcp_oauth_validate`: where the method lives**

`mcp_oauth_validate`, spelled `McpOauthValidate` in Go, is a method of the credentials resource in Claude Managed Agents (beta). Credentials are nested under vaults, so the full path includes both names:

```
client.beta.vaults.credentials.mcp_oauth_validate    // Python, TypeScript
client.Beta.Vaults.Credentials.McpOauthValidate      // Go
```

The vault resource does not have this method. A vault offers `create`, `retrieve`, `update`, `list`, `delete` and `archive`.